Plus AI MCP is not limited to producing new decks. The Claude marketplace plugin can also open up existing presentations for editing, changing both the content of slides and their layouts. It generates four kinds of visual elements as well: charts, tables, diagrams and icons.